`GET /v1/sessions/{id}/events` is the polling endpoint of Claude Managed Agents. It returns a session's events as a paginated list and accepts two query parameters: `limit`, which defaults to 1000, and `page`. The request is a plain paginated GET that returns immediately. It is not a long-poll, so the server does not hold it open to wait for new events.